**Plugins Claude Code won't prompt for**

Claude Code stays silent about a CLI's recommended plugin if the user already has it installed, if a policy blocks it, or if it is missing from Claude Code's local copy of an official marketplace. The plugin has to be both official and installable. Claude Code applies this check to the identifier given in the `value` attribute of the `<claude-code-hint />` tag that the CLI writes to stderr.